Tying a customer commitment to production and shipping takes the sales order number (Infor M3's customer order number). Connecting a production run to its output, quality results and cost takes the production work order number (Infor M3's manufacturing order number). Purchase orders, incoming material and supplier quality meet on the supplier ID or vendor number, while product, production, quality and purchasing meet on the part number held in the NetSuite or Infor M3 item master. For all four keys the authoritative system is the ERP, according to the join-keys reference of Claude for Manufacturing's `data-consolidate` skill.